The support manager of a tabletop role-playing companion app should see the queue of flagged conversations on Claude Platform on AWS, while a senior colleague alone reads what users and the model wrote. The developer needs to know where the permission line falls.

The Safety Cases API, for reviewing messages flagged by automated safety monitoring, splits reading across three IAM actions:

```text
RevealAccountComplianceReviewCases    GET /v1/compliance/review/cases
                                      GET /v1/compliance/review/cases/{id}
RevealAccountComplianceReviewNotices  GET /v1/compliance/review/notices
RevealAccountComplianceReviewItem     GET /v1/compliance/review/items/{id}
```

Prompts and responses are readable only with `RevealAccountComplianceReviewItem`. The manager therefore gets the cases and notices actions, and the senior colleague also gets the item action. All three are account-scoped and need `Resource: "*"`, so both people should be trusted with the whole organization's Safety Cases.